**Q: I was looking through our Claude apps gateway database and found both `spend` and `pooled_spend`. How do they differ, what unit are the numbers in, and how long do the rows stay?**

Both Postgres tables record amounts in cents, but at different levels. The `spend` table has period-to-date spend counters per principal, meaning per identity that the Claude apps gateway tracks. The `pooled_spend` table has each group's monthly spend against its pooled budget, and it exists from gateway v2.1.316 on.

One setting controls retention for both tables: `admin.spend_retention_months`, which defaults to 13. An hourly sweep in the gateway enforces that window. Change the setting if you want to keep more or less spend history.